The `code-quality` example plugin pairs each of its two agents with one of its two skills. It is the standard example in the plugin-structure skill of plugin-dev, in the GitHub repository anthropics/claude-plugins-official. Under "Integration with Skills", the `code-reviewer` agent file says: "Automatically loads `code-standards` skill for project-specific guidelines." The `test-generator` agent file says under the same heading: "Automatically loads `testing-patterns` skill for project-specific test conventions."